Anthropic's forward deployed engineering (FDE) team reports that an enterprise team can build a working agent prototype in days, while moving that prototype into production takes much longer, especially in regulated industries. In the team's experience, most of the time goes to work around the agent rather than to the agent itself. Examples include obtaining access to the systems the agent reads from and writes to, getting time from subject matter experts to review whether its outputs are right, and securing sign-off from the risk and compliance stakeholders who own the outcome if something goes wrong.